A warehouse inventory service gets schema-shaped JSON from a Claude Fable model. The company already runs under Enterprise Frontier Safeguards zero data retention (EFS ZDR), and after it brought in a key that it manages itself, the developer found that the JSON feature was no longer available for this model.

This is a defined interaction on the Claude API. Under EFS ZDR, which is in beta, a customer-managed key turns off structured outputs with Claude Fable and Claude Mythos models. Structured outputs is the Messages API (`/v1/messages`) feature that works from a JSON schema.

The rule names three conditions together: EFS ZDR, a customer-managed key, and a Claude Fable or Claude Mythos model. The inventory service meets all three, which explains the symptom. Apart from this case, structured outputs are "Yes (qualified)" for ZDR, with only the schema cached, for up to 24 hours since last use.